**How to find your way through Zoom's RTMS repositories**

RTMS, short for Real-Time Media Streams, has its own group in the list of official Zoom repositories that ships with the partner-built Zoom plugin in Anthropic's knowledge-work-plugins repository. One way to work through those repositories is in three steps.

**1. Begin with an introductory sample.** A Node.js developer can open `rtms-quickstart-js`, the Node.js quickstart. The repository `rtms-developer-preview-js` is a hello world for the developer preview. For more examples, `rtms-samples` collects the official RTMS sample apps.

**2. Pick the library that matches your language.** Projects in Node.js, Python or Go are served by `zoom-rtms`, a cross-platform RTMS wrapper. Its list name differs from its address: the entry is called `zoom-rtms`, but the repository is at github.com/zoom/rtms. Projects in C++ are served by `rtms-sdk-cpp`, the C++ RTMS SDK (librtmsdk).

**3. Study a meeting assistant.** Three official samples are relevant here. The RTMS group contains `rtms-meeting-assistant-starter-kit`, a starter kit for meeting assistants, and `zoom_rtms_langchain_sample`, which applies LangChain to transcripts in order to produce action items. The third, `arlo-meeting-assistant`, is easy to miss, because the plugin's list places this RTMS-powered meeting assistant under the Zoom Apps SDK heading and not under RTMS.

As an illustration, a Python developer who wants action items from meetings would look at `zoom-rtms` for the wrapper, browse `rtms-samples` for official sample apps, and read `zoom_rtms_langchain_sample` for the transcript-to-action-item step.